**For a production ticket classifier on Claude, I was planning on a plain prompt with temperature pinned to 0. Is that what Anthropic's Cookbook suggests?**

Neither part matches. The Claude Cookbook guide "Classification with Claude" recommends RAG with chain-of-thought for the best accuracy. That means retrieving similar labeled tickets as few-shot examples and having Claude reason step by step before it outputs a category. This approach reached 95.59% in the guide's recorded run with the Promptfoo evaluation toolkit, on `claude-haiku-4-5` and 68 insurance tickets, while the simple prompt stayed around 70%.

As for sampling, leave it at its defaults on current Claude models. They no longer accept `temperature`, so omit that parameter from your request.